A team working with Claude Tag in a Slack thread may decide that the reusable instructions Claude follows for a tool or process need an update. Claude isn't able to release that update from within the thread. Those instructions are a skill, and the place to publish a new skill version is admin settings.